**Scoping an integration for a linked Console org with EFS. Parent has compliance off. Which routes are usable?**

A Claude Console organization with Enterprise Frontier Safeguards (EFS), linked under a parent whose Compliance API is off, can call only four groups of Compliance API endpoints:

- **Activity Feed**, including Access Transparency events: `GET /v1/compliance/activities`
- **Transparency log**: the endpoints under `/v1/compliance/transparency_log/`
- **Safety Cases and Safety Notices**: the endpoints under `/v1/compliance/review/cases` and `/v1/compliance/review/notices`
- **Flagged messages**: `GET /v1/compliance/review/items/{item_id}`

Each of them works only with a credential restricted to your organization. Reading a flagged message takes an access token rather than a key. Any Compliance API endpoint outside this list returns an error while the parent's Compliance API stays off.